`client.beta.organization.apps.projects.tags` is a beta resource in the Anthropic TypeScript SDK for the tags on a Claude project. `retrieve` reads the tags with a GET, and `update` changes them with a POST. The two methods share the path /v1/organizations/apps/projects/{claude_project_id}/tags, the return type `BetaProjectTags`, and the argument order of `claudeProjectID` followed by a parameters object. In the code, `client` is an SDK client.

```ts
const tags = await client.beta.organization.apps.projects.tags.retrieve(
  claudeProjectID,
  { ...params },
);
const updated = await client.beta.organization.apps.projects.tags.update(
  claudeProjectID,
  { ...params },
);
```